**`ComputerKeyToolUseBlock` (Claude Messages API)**

`ComputerKeyToolUseBlock` is one variant of `ComputerToolUseBlock` in the Claude Messages API. Its `type` is `"tool_use"`, its `name` is `"key"` and its `toolset_name` is `"computer"`. The `id` string must match `^[a-zA-Z0-9_-]+$`. The `caller` field is a `ToolUseCaller`, which says whether the model or a server tool acting for it made the call. The `input` field is a `ComputerKeyInput`, which describes the key press.

```
type: "tool_use"
id: string
caller: ToolUseCaller
input: ComputerKeyInput
name: "key"
toolset_name: "computer"
```